Planning a catalog job for 400 auction lots, a developer sketches a worker pool: open one conversation per lot, register a describer agent for each, then collect the results. She is looking for the call that opens those conversations.

A dynamic workflow run in Claude Managed Agents (beta) needs no such call. A thread is a context-isolated event stream with its own conversation history, and the server creates session threads for a run as the run's workflow needs them. Her client creates one session and describes the job in a `user.message`. The agent writes the workflow and decides whether to start a run, so its system prompt should say when a run is called for.

Registering describers is optional too. With no list in `workflows.predefined_agents`, the workflow defines every agent it runs, giving each a system prompt and running it on the session agent's model.